**How do I tell the hillclimb report what my eval cases are graded on?**

You declare it in the `metrics` array of `state.json`, the hillclimb/v2 file that an adapter (the code reading your run directory) hands to the renderer that builds `report.html`. Each entry is a `Metric`, which describes one thing every example is graded on. Its shape is `{ id, label?, kind, scale?, better? }`. The `id` is required, and it is the key under which scores for that metric are stored in `scores{}`, so the two spellings have to match.

```json
{
  "metrics": [
    { "id": "correct", "kind": "binary" },
    { "id": "clarity", "kind": "judge" }
  ]
}
```

With this declaration, scores are keyed as `correct` and `clarity`. The fields `label`, `scale` and `better` can be left out.